Which model gained fast mode (research preview) on the Claude API on the day it was released, September 22, 2026? The same model also reached four other platforms at launch: Claude in Microsoft Foundry, Claude Models on Google Cloud (Google managed), and two on AWS, namely Claude Platform on AWS and Claude in Amazon Bedrock. The answer is Claude Opus 5.5, whose model ID is `claude-opus-5-5`.